A logistics company runs a shipment-planning agent that hands route checks to two helper agents. The developer set a location for model processing on the lead agent only, and now wonders whether the helpers can be left alone.

They can't. In Claude Managed Agents (beta), an agent can pin its inference geography with `model.inference_geo`. In a multiagent setup, where a coordinator delegates to the agents on its roster, those pins must be uniform. Two arrangements are valid: the coordinator and every roster member carry the same `model.inference_geo` value, or none of them sets it. A pinned coordinator with unpinned helpers is a mismatch, and so is a pinned helper under an unpinned coordinator.

The developer should give both route-check agents the same pin as the planner, or remove the pin from the planner so that all three are unset.